A DevOps specialist has been handed one of the legal agent templates and told to get it running on Anthropic's platform. She wants to know which command does it and what that command touches.

In the anthropics/claude-for-legal repository, she runs the deploy script from the `managed-agent-cookbooks` directory, passing the template's slug, for example `renewal-watcher`:

```
../scripts/deploy-managed-agent.sh <slug>
```

The script does three things: it uploads skills, creates the leaf workers (the subagents that the orchestrating agent calls), and sends `POST /v1/agents` with the resolved config. Before running it, she can read two files that every template ships with. `steering-examples.json` holds example steering events, the messages that direct the agent, and a per-agent README covers that agent's security tier and its handoffs.